The 5-minute prompt cache on the Claude API does not survive an 8-minute gap unless something refreshes it. Anthropic checked this on October 20, 2026, with a 10,000-token system prompt, three times each on Claude Fable 5.1, Claude Opus 5.5, Claude Sonnet 5.5, and Claude Haiku 5.5. With no refreshing request in between, the request sent 8 minutes after the cache write read nothing from the cache and wrote the prefix again. All 12 trials ended that way.